# Questions and answers: the site safety check in Claude Desktop on 3P

In Claude Desktop on third-party (3P), Claude reaches web pages in two ways. Claude in Chrome is Anthropic's extension for the user's own Google Chrome or Microsoft Edge, and on 3P it is available only to organizations managed from the Enterprise Admin Console. The built-in browser is part of the desktop app.

**What does the site safety check compare?**
It compares website addresses with Anthropic's site safety list. Claude in Chrome checks website addresses against the list, and the built-in browser checks public website addresses against the same one.

**What do the basic logs hold?**
Anthropic retains basic Claude in Chrome safety check logs with four items: the user's account ID, the IP address, the timestamp of the request, and the OS/Chrome version. No URL, page content, or prompt content appears in them.

**Is the account ID always filled in?**
Not for the built-in browser. There the account ID is empty unless the organization uses the Enterprise Admin Console. The reason is that only a console-managed app sends the check as a signed-in user.

**Does anything change when a checked site turns out to be on the list?**
Yes, Anthropic makes an additional record. It holds the site's host name, the site's category on the list, whether the check was sent as a signed-in user, and the time.

**Does that additional record carry identifiers for the user or organization?**
It has no account ID, no organization ID, and no IP address.